On Monday a data analyst pushed a bug fix to his reporting plugin, and on Wednesday a coworker still sees the old behavior. The plugin lives in its own git repository, and the company's catalog, kept in a separate repository, only points at it.

This delay is expected in Claude Desktop on 3P (third-party). The catalog is a plugin marketplace, a `marketplace.json` file that lists Claude plugins, and a change pushed to a plugin's own repository doesn't reach devices on its own. Devices get it once the marketplace changes, or once a user refreshes the marketplace or updates the plugin. The coworker can get the fix today by refreshing the marketplace or updating the plugin herself. To deliver it without waiting for each user, the analyst asks the marketplace's maintainer to make a change to the marketplace.